A university student in Madrid is chatting with Claude when his roommate comes in badly hurt. Earlier in the conversation, a notice had listed people to talk to during hard moments, and he considers starting there.

He should not. The crisis support resources that Claude displays, meaning crisis helplines and a digital safety plan, are not the place to turn for medical emergencies, active injuries, or situations of immediate physical danger. Those call for emergency services or the nearest emergency room. In much of Europe the number is 112, so that is what he should dial. Someone in the US or Canada would call 911. Helplines give emotional support in difficult moments, and a safety plan helps a person get through thoughts of suicide or self-harm, but an active injury needs emergency care.